**From SDK startup to cleanup in a Zoom Windows app**

Taking a Zoom Windows SDK program from start to finish involves initializing the SDK with the web domain `L"https://zoom.us"`, creating an auth service, authenticating with a message loop (the processing of Windows messages that lets callbacks arrive), running a main message loop, and cleaning up. With `<windows.h>`, `<zoom_sdk.h>` and `<auth_service_interface.h>` included and `using namespace ZOOM_SDK_NAMESPACE;` declared, that order is what the complete C++ example in the Windows message loop guide of the Zoom plugin (anthropics/knowledge-work-plugins) follows.

```cpp
InitParam initParam;
initParam.strWebDomain = L"https://zoom.us";
InitSDK(initParam);
IAuthService* authService = nullptr;
CreateAuthService(&authService);
if (!AuthenticateWithMessageLoop(authService, L"your-jwt-token")) {
    std::cerr << "Authentication failed" << std::endl;
    return 1;
}
// main message loop
CleanUPSDK();
```